Claude Opus 5.6 comes with two conditions on Microsoft Foundry. First, its only hosting option is Hosted on Anthropic, so `claude-opus-5-6` has no version on Azure infrastructure. Second, it is a Covered Model, the group of models that require 30-day data retention. The exception is an organization that qualifies to use it with zero data retention, and your account team is the one to ask about whether you qualify.